Onboarding doesn't end a platform's work under Enterprise Frontier Safeguards (EFS) on Amazon Bedrock. End customers can lose approval, so the company serving Claude to them keeps watch on each customer's approval status. When another end customer signs up later, a list ID saved from an earlier onboarding shouldn't simply be reused. The check for the newcomer is made against Anthropic's newest eligibility list, identified by an ID beginning with `elst_`.